**`--append-subagent-system-prompt-file` in Claude Code**

`--append-subagent-system-prompt-file` takes a file path and is the file-based counterpart of `--append-subagent-system-prompt`. That flag, used in Claude Code's non-interactive mode, appends text to every subagent's system prompt apart from a forked subagent's. Choose the file flag when the text is too long to pass on the command line. It requires Claude Code v2.1.261 or later.

```bash
claude -p --append-subagent-system-prompt-file ./subagent-notes.txt "Review my changes"
```